An office manager assembling a bid for an HVAC company finds only a rough dollar amount for an old school job, and the agency wants exact figures. When a number, reference or credential is missing, the grant-rfp-writer skill in Anthropic's Small Business plugin tells Claude to mark it and ask. The mark is a gap marker, a note left in the draft. Its drafting reference gives this sample:

```
[NEEDS RAY] Section 3, past performance ref #3 — need the contract value
and period for the Millbrook school district job. Says "approximately
USD 200k" in the 2024 proposal; the solicitation wants exact figures.
```

A good gap marker has three properties: it names who can answer, it says exactly what is needed, and it says why the placeholder is not good enough. The office manager's marker would name the colleague who holds the contract details.